# Config review: a research agent on Claude Managed Agents

**Job:** look up prices on three known vendor sites, install a data library, and write a summary from an uploaded spreadsheet.

**Submitted toolset in the agent config:**

```yaml
{type: agent_toolset_20260401, configs: [{name: web_fetch, enabled: false}, {name: web_search, enabled: false}]}
```

The environment config, which defines the sandbox, leaves `networking` unset. The review walks the job clause by clause to see whether the config can do it.

**Every verb needs an enabled tool or MCP server.** "Look up prices" has none, since both web tools are off. Looking things up online requires them to be switched on:

```yaml
{type: agent_toolset_20260401, configs: [{name: web_fetch, enabled: true}, {name: web_search, enabled: true}]}
```

**Set `networking` explicitly.** Don't depend on the API default. The sites are known in advance, so `limited` fits, and `unrestricted` isn't justified because that mode is for hosts that can't be listed beforehand.

**Every external host must be reachable.** Put the three vendor sites in `allowed_hosts`. A `limited` environment with no hosts listed leaves `web_search` and `web_fetch` returning no result and no page.

**Allow the install.** The job pulls in a library, so add `allow_package_managers: true` to the `limited` environment.

**Every referenced file, repo or dataset must be mounted.** The spreadsheet appears in the job description but isn't attached.

**Credentials.** Each MCP server and repo mount needs one. This job has neither, so the check passes.

**"Done" must be checkable.** "Write a summary" isn't gradeable as written. State what it must contain, such as one price per vendor for each spreadsheet row.